**All domains under Allow network egress**

**All domains** is one value of the **Domain allowlist** row under the **Allow network egress** toggle at **Organization settings > Capabilities**. With the unified HIPAA configuration applied, it doesn't open access for Claude Code cloud sessions. While it's selected, those sessions can't reach any domain allowed there. The Owner has to select **Package managers only** or **None**, and accept the notice if one appears after the change.